A developer inherits a podcast-notes service whose configuration file holds several Claude model names. One reads `claude-fable-5-1`, and comments beside others say "alias" or "pinned". She has been guessing what those comments mean and hesitates to edit any of the strings.

Claude Platform has a page for this question, titled "Model IDs and versioning", at https://platform.claude.com/docs/en/about-claude/models/model-ids-and-versions. It explains how model IDs, aliases, and pinned snapshots work, so she can look up the terms from those comments before changing the file.

A model ID is the string that identifies a model, and it can differ by platform. Claude Fable 5.1 is `claude-fable-5-1` on the Claude API, `anthropic.claude-fable-5-1` on Amazon Bedrock, and `global.anthropic.claude-fable-5-1` on Amazon Bedrock (bedrock-runtime). For the rules on aliases and snapshots, she should read the versioning page.